Three questions come up when managing per-person spending in a Claude Enterprise organization: how to cap one member, where a member's current cap comes from, and what to do when someone asks for more. One interface answers all three, the Spend Limits API. Check the organization type first, though. A team that runs a Claude Platform (Claude Console) organization cannot use the Spend Limits API, because it is offered exclusively to Claude Enterprise organizations.